For the Coverage section of a scan report, the Claude Security plugin's `ci-review` skill points to `${CLAUDE_PLUGIN_ROOT}/skills/claude-security/specs/report-spec.md`, a file it calls REPORT SPEC. Its helper scripts live in a different place, the directory `${CLAUDE_PLUGIN_ROOT}/scripts`, which the skill labels SCRIPTS. The `ci-review` skill is the scan run by the plugin's GitHub Action, and it says these two paths are filled in when it is invoked and should be used exactly as they appear.